**Giving a Managed Agents session something to do with cURL**

Suppose a developer has an existing session in the Claude Managed Agents beta (`managed-agents-2026-04-01`) and wants the agent to review an auth module. The instruction is written as a text content block, and that block goes into a `content` array. The event wrapping the array is POSTed to `/v1/sessions/$SESSION_ID/events` as an item of `events`, and its type is `user.message`.

```bash
HEADERS=(
  -H "Content-Type: application/json"
  -H "x-api-key: $ANTHROPIC_API_KEY"
  -H "anthropic-version: 2026-10-21"
  -H "anthropic-beta: managed-agents-2026-04-01"
)

curl -X POST https://api.anthropic.com/v1/sessions/$SESSION_ID/events \
  "${HEADERS[@]}" \
  -d '{"events": [{"type": "user.message", "content": [{"type": "text", "text": "Review the auth module for security issues"}]}]}'
```